Late in the month, a bookkeeper at a small bakery has an exported sales report and a few photographed receipts sitting in his conversation with Claude. The owner has asked for them, and he wants a link he can paste into a message without switching to another window.

The WeTransfer connector for Claude handles that in two steps. First he connects his WeTransfer account. Then he simply asks to share the files. The connector uploads them to WeTransfer and returns a shareable download link, and he never has to leave the conversation. It works for any file from the chat, including documents, images, exports and generated assets, so his report and his receipt photos both qualify.